**How to share a Claude Doc with Anyone with the link**

Claude Docs can be shared through an option named "Anyone with the link." This guide covers what to check beforehand, the steps themselves, and the access that recipients get.

**Before you start: check your plan**

| Plan | Is Anyone with the link available? | Organization control |
|---|---|---|
| Free, Pro, Max, Ultra | Yes | None stated |
| Team | On eligible plans | Owners decide |
| Enterprise | On eligible plans | Owners decide |

If you work on a Team or Enterprise plan, the choice is not yours alone. Your organization's Owners determine whether people may use this kind of sharing, and they do so with the External sharing setting under Organization settings > Artifacts. An Owner is the person to ask whether it has been permitted.

**Steps**

1. Open the Claude Doc that you want to share.
2. Click Share.
3. Choose Anyone with the link.

**What recipients can do**

Access through the link is view-only. People who open the doc from the link can look at it, and viewing is the only thing the link lets them do. Use this option when the aim is to have someone read the doc, and keep in mind that it does not let that person change the contents.